**Q: My Claude Code mod opens a pane on its own. It works on my wide monitor, but a colleague with a 120-column terminal never sees it. What's the rule?**

A pane opened without the user asking is placed only from 144 terminal columns. Your colleague's 120 columns fall short of that, so the pane isn't placed for them.

The threshold drops after the user has opened the pane once. From then on, it is placed from 110 columns, and a 120-column terminal qualifies. A terminal narrower than 110 columns stays below both thresholds. These column figures concern panes that the mod opens unprompted, so don't rely on such a pane as the only way to show something important to users with narrow terminals.